A developer of a genealogy research helper is adding a lint check for the Anthropic settings files that teammates write by hand. Some files start with `"version": "1.0"` and some do not, and he is unsure whether to fail the build on the ones that lack it.

These files are profile configs, the named configurations in `<config_dir>/configs/` that the Claude SDK and the `ant` CLI read. A hand-authored config may leave `version` out. The SDK then treats the file as the current version, so a missing field is no reason to reject it.

When the field is present, the check can verify its shape: it sits at the top level and is a string in `major.minor` format, such as `"1.0"`. The same field appears in the profile's credentials file under `<config_dir>/credentials/`, and the SDK writes it automatically.